**How often does an MCP Working Group have to meet? Weekly?**

There is no required cadence. SEP-2149, the Final process proposal on Model Context Protocol (MCP) group governance and charters created on 2025-01-15, leaves meeting frequency, format and duration to each group's Leads. They decide based on what the group currently needs and where it is in its lifecycle.

This applies to both group types. A Working Group (WG), which produces deliverables such as specification proposals and code, may meet weekly when a specification release is close. An Interest Group (IG), which focuses on discussion and gathering requirements, may meet monthly during early exploration or do most of its work asynchronously. Weekly meetings are one option among several, not a rule.